**Mailchimp, Shopify and Square call shapes**

`get_capabilities` in Mailchimp needs two parameters, according to the connector notes in Anthropic's small-business plugin: `user_request`, the owner's goal in words, and a `category` from its enum. Its reply is presented verbatim. Shopify's `get-inventory-levels` takes one `productId` per call and has no bulk read. Square's `get_service_info` and `get_type_info` fail on a bare call and need a `service` string first, such as `payments`, `refunds`, `inventory` or `customers`. After that, `make_api_request` runs against the chosen service.